An empty string is what the Claude API returns in place of a label or notes that were never supplied for a new organization webhook endpoint. A beta request to `POST /v1/organizations/webhooks` (with `anthropic-beta: webhooks-2026-10-07`) that sends only `enabled_events` and `url` gets a response containing these values:

```json
{ "name": "", "description": "" }
```

The short label is the `name` field, and the notes are the `description` field.